A director of research editing a draft finds a line asserting that costs are coming under control, and she cannot tell whether it is her team's view or the company's. The equity research template of the S&P Global plugin's tear-sheet skill, in the `anthropics/financial-services` repository, addresses this in its rules for Recent Earnings Highlights. Commentary from the earnings call is to be attributed to management, using openings such as "Management highlighted…" or "CFO noted…", rather than written as declarative claims.

Under that rule, a remark about cost structure made by the finance chief would begin with "CFO noted…" so the reader knows who said it. The skill states the intended tone directly: the earnings highlights should feel like an earnings recap, not a press release summary.